**Can Claude attach a file from my laptop to a web form in the built-in browser?**

*I'm new to Claude Desktop on third-party (3P). While coding, I'd like Claude to open a page and upload a file for me. Is that possible?*

Yes, with Claude Desktop 19.39161.0 or later. From that version on, Claude can take a file from your device and upload it to a page in the built-in browser during a local Code session. If it doesn't work, check your version first. Then ask how your organization manages the app: where it uses the Enterprise Admin Console, uploads might not be available to users. Be aware that in **Auto mode** and bypass permissions mode, most uploads from the session's folders go ahead without your approval.